Two teams at a travel agency each want a container for agent memories on Amazon Bedrock, and both would like to call theirs "User Preferences". The developer setting them up in Terraform wonders whether the second one will be rejected, and what else he is obliged to fill in.

With the `anthropic_beta_bedrock_memory_store` resource of the Anthropic Terraform provider, names don't have to be unique, so both stores can carry the same one. `name` is also the only required argument. It is a string of 1 to 255 characters, and it can't contain control characters.

```terraform
resource "anthropic_beta_bedrock_memory_store" "bookings" {
  name = "User Preferences"
}
```

The wording matters beyond his own bookkeeping, because the name is shown to the agent in sessions that attach the store. Each store still has its own unique `id` (`memstore_...`), whatever its name.